The memory tool and context editing were released together as betas on the Claude Platform on September 29, 2025. Each dealt with information in conversations, at a different scope. The memory tool worked across conversations, enabling Claude to store information and consult it. Context editing worked on the context of a conversation, providing strategies that managed that context automatically.